Between `bash_20241022` and `bash_20250124`, the two versions of the Claude API bash tool, new integrations should use the second. The bash tool lets Claude request shell commands for your application to run. `bash_20241022` carries three limits. It works with one model only, the October 2024 Claude Sonnet 3.5, which is retired. Each request using it must send `anthropic-beta: computer-use-2024-10-22`. The SDK offers it only in the beta namespace. `bash_20250124`, the current version, needs no beta header and is accepted by all current Claude models.